The `cold-start-interview` skill in Anthropic's commercial-legal plugin (claude-for-legal repository) lists failure modes for Claude to avoid, and two concern the practice profile it writes. "Don't write YAML": the profile is prose with occasional tables, because users edit it in a text editor, not a schema validator. "Don't skip the seed docs", which are the team's recent signed agreements: the interview reveals what the team thinks its playbook is, while the documents reveal what it actually is. The skill adds that both matter.